Skills that keep their value while AI technology keeps evolving are the goal behind one of Claude Academy's courses. Quick tips and tricks are simple and temporary, and the course looks past them toward a durable framework for working with AI systems. That course is "AI Fluency: Framework & Foundations", and it suits a learner who wants lasting abilities.